During code review for a subtitle-timing agent on Claude Haiku 4.5, a teammate finds this line pasted into the system prompt by hand:

```xml
<budget:token_budget>200000</budget:token_budget>
```

The author added it hoping to tell Claude how large its window is. The line should be removed. It is one of the tags behind context awareness, the ability of Claude Sonnet 4.5 and Claude Haiku 4.5 to track their remaining context window. The Claude API injects these tags automatically for those two models. There is nothing to enable, and developers never send the tags themselves.

No other model receives the tags from the API. If the team later changes models, task budgets (in beta, on models that support them) give a model an explicit budget. Claude Sonnet 4.5 is retired on Anthropic-operated platforms; partner-operated platforms set their own schedules.